**Q: Some of my decks get presented in a room and others just get emailed around ahead of time. Does Anthropic's pptx skill treat those differently?**

It does. The pptx skill in the anthropics/skills repository on GitHub, which instructs Claude on PowerPoint work, says to build a deck for how it will be used. A live deck gets narration and possibly discussion. A pre-read, the kind of deck people read in advance, has to carry the whole narrative itself.

Audience matters as well. According to the skill, executives in a live meeting need few words and highly visual slides. Detailed, word-heavy slides are sometimes right for subject-matter experts or for a deck read offline, and analytical reports lean on charts and tables.